For independent contractors in the United States, work-for-hire reaches only the enumerated categories of a statutory doctrine, 17 U.S.C. § 101. In the UK, assignment is implied for employment relationships, though not always where a contractor is involved, and civil-law jurisdictions take yet another approach. That is the summary given by the jurisdiction note step of `/ip-clause-review`, the IP clause review skill in the ip-legal plugin of Anthropic's claude-for-legal repository.